**`/context` and `/compact` in Claude Code 2.1.216**

`/context` and `/compact` both gained clearer signals in Claude Code 2.1.216, released July 20, 2026. With that version, `/context` showed an explicit warning when the conversation exceeded the context window. The same release changed how an unsuccessful `/compact` appeared: a failed compaction displayed as an error, so it could be recognized as a failure.